`agent.custom_tool_use` and `user.custom_tool_result` are the request and the reply of a custom tool call in Claude Managed Agents (beta). A custom tool is one whose execution belongs to your code. The agent emits the first event, then waits. Your code, which can be a self-hosted sandbox worker, runs the tool and sends the second event. The result must match the call, because the matching result is what the agent is waiting for.